Hold on to your old computer until your Claude Desktop move is complete. Your data remains on that machine after you export it, and the process doesn't sync the two computers. What Claude for Government provides, when your organization allows it, is a copy: the zip export made on the old computer and imported into Claude Desktop on the new one.